**Upload tool throws "Unknown tool: s3upload". Where did the underscore go?**

*My class is `S3Upload`. `GetWeather` maps to `get_weather` without trouble, so I expected the same word split.*

The digit is the reason. The Anthropic Java SDK converts a tool class's simple name to lowercase snake case, and it looks at the characters around each capital to decide on an underscore. A capital gets one after a lowercase letter, or when it sits between an uppercase letter and a lowercase one. The `U` in `S3Upload` follows `3`, which fits neither rule, so the name in Claude's tool calls, returned by `toolUseBlock.name()`, is `s3upload`.

Either match `"s3upload"` in your code, or set the name you prefer, which the SDK then uses as written:

```java
@JsonTypeName("s3_upload")
static class S3Upload {
    public String path;
}
```